**Keeping a public MCP server from racking up AI costs**

The owner of a publicly accessible Model Context Protocol (MCP) server faces a cost problem if the server calls Claude itself: random users could generate unlimited text, and the owner would pay for all of it. The problem goes away when every MCP client makes its own model calls and covers its own AI usage while continuing to use the server's functionality. Sampling is the MCP feature that does this, and public servers are where it offers the most value.